**`client.beta.organization.spend_limits.effective.list` (Anthropic Python SDK, beta)**

`client.beta.organization.spend_limits.effective.list(**params)` is the one method on the `effective` sub-resource of organization spend limits in the Anthropic Python SDK. This beta method calls GET /v1/organizations/spend_limits/effective and returns `SyncPageCursor[BetaSpendSummary]`. Its item type differs from that of `client.beta.organization.spend_limits.list(**params)`, which returns `SyncPageCursor[BetaSpendLimit]`.

```python
effective = client.beta.organization.spend_limits.effective.list(**params)
# SyncPageCursor[BetaSpendSummary]
```